**What does "workflow" mean in Claude app design?**

It means a predefined series of calls to Claude, built to solve a known problem or a known set of problems. A recipe is the closest comparison: you know exactly which ingredients you need and which steps to follow before you begin cooking.

Suppose your application always takes a meeting transcript, asks Claude to pull out the decisions, and then asks Claude to draft a follow-up message from those decisions. The input is known, the two calls are known, and their order is set by you. That is a workflow. The other main pattern is an agent, where Claude receives tools and works out the steps itself.